**Q: We're on a Team plan, so I figure IT has to roll out the Claude extension for Google Docs, and only Pro or Max users can install it themselves. Correct?**

That's mistaken. Claude for Google Workspace, the beta sidebar for Google Docs, Sheets, and Slides, can be installed in two ways: by an individual for their own use, or by an admin for the organization. Which route is open to you depends on your Google Workspace admin's Marketplace settings, not on your Claude plan. A Team user whose organization permits Marketplace installs can add it personally. Any user whose organization blocks the app needs an admin to allow or install it. The extension is available on Pro, Max, Ultra, Team, and Enterprise plans.